**Troubleshooting: my results don't match the numbers in Anthropic's cost and intelligence guide**

*Symptom.* You tested a model or effort level on Claude Platform, and your score or cost differs from a figure in Anthropic's guide to optimizing for cost and intelligence.

*Possible cause: the benchmark is public.* Many of the benchmarks used are openly available, so a model might have encountered their tasks during training. Such exposure can lift scores and shift costs, and the size of the effect can vary between models and between settings.

*Possible cause: you are comparing against Claude Sonnet 5.5 results from September 24, 2026.* Those runs were made on a pre-release build of Claude Sonnet 5.5. A fallback model does not explain any gap, because no attempt in those runs was answered by one.

*Possible cause: you set a chart beside your bill.* A chart marked "notional USD" shows the token counts of each request priced at the guide's stated rates. It does not report invoiced amounts.

*Possible cause: you compared GDPval scores with published ones.* GDPval is OpenAI's 2025 benchmark of knowledge-work deliverables graded against task rubrics. In Anthropic's run, 210 gold-set tasks were each attempted once and a Claude model served as grader, which is why absolute scores may not line up with results published elsewhere.

*What to do.* Use Anthropic's comparisons to decide which configurations deserve a test, then confirm the comparison on tasks from your own workload.